A `json_retries` counter keeps a Python manual tool loop on the Claude API from re-issuing a turn forever after `ValueError`, the exception raised for streamed tool JSON that the SDK cannot parse. It goes up by one per failure and re-raises once it exceeds 2. A successful turn sets it back to 0, since the cap covers consecutive failures of a single turn. API errors are not `ValueError`, so they propagate past the guard.

```python
json_retries = 0
while True:
    try:
        with client.messages.stream(
            model="claude-opus-5-6", max_tokens=64000, tools=tools, messages=messages
        ) as stream:
            for event in stream:
                ...
            response = stream.get_final_message()
        json_retries = 0
    except ValueError:
        json_retries += 1
        if json_retries > 2:
            raise
        continue
```